Automatic caching in the Anthropic Python SDK is requested with a top-level `cache_control` argument on `client.messages.create`, next to `model`, `max_tokens`, `system` and `messages`:

```python
client = anthropic.Anthropic()

response = client.messages.create(
    model="claude-opus-5-6",
    max_tokens=1024,
    cache_control={"type": "ephemeral"},
    system="You are a writing coach who comments on structure and tone.",
    messages=[
        {"role": "user", "content": "How should I open a short story?"}
    ],
)
print(response.usage.model_dump_json())
```

The system places the cache breakpoint, where the cached prefix ends, on the last cacheable block. It shifts forward as the conversation lengthens, and later requests with the same prefix reuse the cached content without further work.